Four tests confirm a payroll journal entry once it has been posted. Debits and credits must total the same amount. The net pay recorded must equal what the payroll provider actually debited from the bank. Hours allocated to jobs must add up to total paid hours less any hours that went unallocated. Finally, the entry must fall in the period of the pay date and not the period end. Together these form the reconciliation check in payroll-prep, a skill in Anthropic's small-business plugin.